**Q: We're halfway through swapping the CA on our MCP tunnel. Can I start the certificate option change now and get both done in one window?**

Finish the CA work first. On an MCP tunnel in Claude Enterprise, any replacement of a certificate authority (CA) has to be complete before you begin changing the tunnel's certificate option. Treat them as two tasks in sequence. Once the CA replacement is done, start the option change: add a second install that uses the new certificate option, confirm that it passes the setup page's tool call test, and remove the first install. The ordering applies whether you deploy with Helm or with Docker Compose.